# Review notes: adding design tokens for Claude Code artifacts

**Context.** The team has Claude Code keep a checklist artifact current during long tasks, so people with the link can track progress without reading the terminal. An artifact is a live page published to claude.ai, available on Pro, Max, Ultra, Team, and Enterprise plans, and it stays private until shared. The usual prompt is:

```text
Turn this migration plan into a checklist artifact. Check items off as you complete them and add a note for anything you skip.
```

This change adds the following to CLAUDE.md so those checklists carry the product's branding:

```markdown
## Design system

- Colors: primary #1a4d8f, accent #f59e0b
- Spacing: 8px scale, 6px border radius
```

**Comment 1, placement.** CLAUDE.md is a suitable home for design tokens, the named color, typography, and spacing values a design system reuses. A theme file in the repository would serve equally well.

**Comment 2, format.** The author asked whether the heading must read exactly `## Design system`. It doesn't. Claude needs only a clear list of colors, fonts, and spacing.

**Comment 3, missing typography.** A specific typeface has to be named in the design system or in the prompt. Please add:

```markdown
- Typography: Inter for body, JetBrains Mono for code
```

Fonts from Google Fonts can be loaded from there. Claude inlines any other typeface as a `@font-face` data URI. Every typeface receives a fallback stack, which keeps the page rendering when a font doesn't load.

**Comment 4, limits.** These tokens outrank Claude's own design choices, but a prompt outranks the tokens. A teammate who requests a different accent color in a prompt will get that color.